Gate cameras at a freight yard push trailer photos straight into a pipeline that the developer has no permission to change. Claude, called through the Claude API, returns boxes around container numbers, but the boxes land up and to the left of the text.

Claude reports pixel positions in the image it processed, which is the upload after resizing to the model's limits. When resizing before upload is impossible, rescale afterward. This Python helper recovers the processed size:

```python
import math

def count_image_tokens(width, height):
    return math.ceil(width / 28) * math.ceil(height / 28)

def resized_size(width, height, max_edge=1568, max_tokens=1568):
    def fits(w, h):
        return (
            math.ceil(w / 28) * 28 <= max_edge
            and math.ceil(h / 28) * 28 <= max_edge
            and count_image_tokens(w, h) <= max_tokens
        )

    if fits(width, height):
        return (width, height)
    if height > width:
        resized_h, resized_w = resized_size(height, width, max_edge, max_tokens)
        return (resized_w, resized_h)
    aspect_ratio = width / height
    lo, hi = 1, width
    while lo + 1 < hi:
        mid = (lo + hi) // 2
        if fits(mid, max(round(mid / aspect_ratio), 1)):
            lo = mid
        else:
            hi = mid
    return (lo, max(round(lo / aspect_ratio), 1))
```

Dividing a returned coordinate by those dimensions gives a normalized value, and multiplying that by the original size places it on the photo. The defaults suit standard-tier models; high-resolution-tier models need `max_edge=2576, max_tokens=4784`. The upload's pixel dimensions must be known, so PDF uploads are excluded.